# Who pays when a linked billing request fails?

Linked billing, a beta feature of Claude Platform OAuth, lets an app charge Claude API requests to a customer's organization. Failure can happen at different moments, and the moment decides both the likely cause and the bill. The error `linked_organization_billing_unavailable` shows this clearly.

**Refused at the door.** If the error comes before Claude starts replying, Anthropic is unable to bill the organization. Suspension is one possible reason, and the response gives no explanation. Nobody is charged. The customer should review their Claude account and their billing status with Anthropic. An organization that has billing set up but no credit when the request arrives gets a different code, `linked_organization_spend_limit_reached`.

**Cut partway.** If Claude has already begun, the usual cause is credit running out, although a suspension can also stop a reply. The customer should buy credits on their Billing page or check the account. The interrupted reply costs no one anything. Finished steps are different: suppose Claude completes a turn, calls web search, and is then cut while writing the answer. The customer pays for that first turn.

**Telling the two apart.** A request without streaming returns HTTP `402` in both situations, so apply both remedies. A streamed reply has already sent status `200` by the time it is cut, so the error travels inside the stream:

| Endpoint | How the cut appears |
| --- | --- |
| `/v1/messages` | An `error` event with `error.type` set to `billing_error` and this code in `error.details.error_code` |
| `/v1/chat/completions` | A final `data:` line with an OpenAI error object whose `error.code` is `billing_error`, and no `[DONE]` afterward |

On `/v1/messages`, the Anthropic SDK's class for a `402` (`PaymentRequiredError` in Python) doesn't catch the streamed form.